**Where the workshop agents look for the API key**

Agents in anthropics/agent-sdk-workshop, Anthropic's Python workshop for the Claude Agent SDK, read the API key from a file called `.env` in the repo root. That file has to be made by running `cp .env.example .env` and then editing the new copy. Skipping this step is the most common mistake. Next comes typing the key into the `.env.example` template, followed by relocating `.env` to another directory. Each of these ends in the same message: "ANTHROPIC_API_KEY is not set".